**Q: Ctrl+E used to explain a Bash command on Claude Code's permission prompt. It's gone, and setting `permissionExplainerEnabled` to `true` doesn't bring it back. What am I missing?**

The feature no longer exists. Claude Code v2.1.257 removed the `Ctrl+E` command explanation on Bash and PowerShell permission prompts, and it removed the `permissionExplainerEnabled` key at the same time. Setting that key has no effect on current versions, whichever value you give it.

What you remember applied through v2.1.256. On those versions, pressing `Ctrl+E` at a Bash or PowerShell permission prompt displayed a model-generated explanation of the command. `permissionExplainerEnabled` was a Boolean global config key, kept in `~/.claude.json`, with a default of `true`, and setting it to `false` turned the shortcut off.